The Quality Supervisor plugin in the Claude marketplace includes a connector named Qase, which connects to `mcp.qase.io`. The listing describes the plugin as driven through the Qase MCP server, with Qase as the system of record. The connector appears first under "What's included," ahead of the plugin's analysis components such as `analyzing-test-coverage` and `triaging-test-failures`.